**The remote server in a Claude Desktop on 3P SSH remote session**

The remote server is a component that Claude Desktop on third-party (3P), version 1.40609.0 or later, deploys to an SSH host. It starts the Claude Code engine there with the policy from the organization's managed configuration and with the inference credential that Claude Desktop passes, if it passes one. Every file read, edit, shell command, and git operation in the session then runs on the host, in the working directory that the user chose on that machine.